**Q: Thesis committee versus lab meeting: does the scientific-problem-selection meta-framework recommend different material for each?**

It does. For a thesis committee meeting, Skill 9 (the meta-framework in Anthropic's bio-research plugin) advises presenting the 3-slide deck from Skill 8, walking through the decision tree from Skill 5, discussing risk mitigation from Skill 2, and showing parameter flexibility from Skill 4.

For a lab meeting, it advises using the elevator pitch from Skill 8, showing updates to the Skill 5 decision tree, discussing the latest adversity and your response to it (Skill 6), and getting input on parameter strategy (Skill 4), which covers the project's fixed and floating parameters. Both lists draw on Skills 4, 5 and 8. Risk mitigation appears only in the committee list, and adversity only in the lab list.